`anthropic-zdr-platform` is the program identifier you pass when asking, through the AWS CLI, for an AWS account's access to zero data retention (ZDR) for end customers (your company's customers) on Amazon Bedrock:

```bash
aws bedrock start-trusted-access-program-account-application \
  --program-identifier anthropic-zdr-platform \
  --region us-east-1
```

The response includes an `applicationToken`. When AWS returns a `ResourceNotFoundException` instead, it doesn't offer the program to this account, and the next move is to send the AWS account ID to your Anthropic account team.